Two statuses summarize how Claude Platform handles data for fetching webpages and PDFs: zero data retention is "Eligible" (Covered Models have restrictions), and HIPAA is "Not eligible". One applicable endpoint is listed for them. It is the Messages API call that adds a web fetch tool to its `tools`, in other words `/v1/messages` with `web_fetch` in the request.